**Recreate the containers, or check where the files went?**

Ask how you replaced `tls.crt` and `tls.key` before choosing a fix for a renewal that left no trace on a Claude Enterprise MCP tunnel. Using `mv` or `install` on Docker Compose calls for creating both containers again, after which they start with the new files. With any other method or platform, the proxy didn't see your files, and you should confirm that this install was their destination. Both fixes are for an `mcp-proxy` log with no failure and no `TLS certificate reloaded`.